A staff engineer's team knows which services share a database and which log lines are noise. She wants her agent to read that knowledge without altering it, and to have somewhere to keep its own notes.

Part 3 of Anthropic's Ship Your First Managed Agent workshop does this with memory stores on Claude Managed Agents. She prompts Claude Code:

```
give it memory
```

Claude Code creates two stores and mounts both into the session. Team history is read-only and is seeded from `memory-seed/`. The agent's notebook is read-write and starts empty.

Memory attaches when a session is created, so a session that is already open does not get it. She starts a new session and runs the incident again.